**Troubleshooting a board deck built by Claude Cowork**

**The deck feels thin, and rewording the prompt hasn't helped.**
Look at access first. The result is mostly determined by what Claude is allowed to read, and one additional connected source usually does more than another prompt rewrite. Check whether Claude can reach the channels where the quarter was discussed, the folder with the finance report and the dashboards.

**You aren't sure the setup is complete.**
The workflow requires Claude Desktop with access to local files and at least one connected source among Slack, Google Drive and email. Claude in Chrome is required when the prompt asks for live dashboard checks.

**A slide shows a different number from your finance report.**
When sources disagree, Claude picks one figure and records the discrepancy in the data appendix. In Claude Academy's example it took Looker's $4.6M over the Drive report's $4.2M, because Apex revenue closed after the report was finalized. Before sharing, open the revenue reconciliation tab, confirm that the figure agrees with your source-of-truth system, and spot-check the slide citing it.

**The structure differs from what the board is used to.**
Drop the previous quarter's deck in with your local files. It is optional, but it lets Claude follow the familiar structure and keep metrics comparable quarter over quarter.

**You suspect the argument has holes.**
Claude has read every source behind the deck. Ask it to play devil's advocate: the three toughest questions the board could ask, and where the narrative is weakest. Then have it add handling for each to the speaker notes, citing specific appendix data points.